An everyday question such as "How do I submit an expense report?" needs a fast, specific answer from internal company sources. A long multi-step investigation, which is what Claude's Research feature provides, is better kept for complex projects. For quick retrieval from the internal tools you've connected, the better fit is enterprise search, Claude's "Ask Your Org" project, available to users on Team and Enterprise plans.